**Setting up credentials for a Node service that talks to Claude. What's the minimum I have to configure in the client?**

Often just an environment variable. The Anthropic TypeScript SDK reads `process.env["ANTHROPIC_API_KEY"]` as the default for the `apiKey` option, so these two clients are equivalent:

```typescript
const explicit = new Anthropic({ apiKey: process.env["ANTHROPIC_API_KEY"] });
const implicit = new Anthropic();
```

One kind of key needs something more. When the key is a personal or service account key scoped to the organization, set the workspace ID in the `anthropic-workspace-id` request header. Check how your key is scoped before you deploy, and add the header if it falls in that group. The SDK has a per-request option for selecting a workspace, described on the Developer API keys page of the Claude Platform docs.